**Q: We've run Claude API agents for a while and plan to apply every input-trimming trick across the board. Fewer prompt tokens always means lower cost, doesn't it?**

Not always. These techniques fall under progressive disclosure (send what the task needs, let the model fetch the rest), and each has conditions for skipping it. Leave a reference document in the prompt when most calls consult most of it anyway, since a document in the cached prefix is cheap, or when your eval shows misses on rules the model now has to look up. Tool search with `defer_loading` pays once schemas pass roughly 10K tokens; below that, the search step is overhead. Files API plus code execution only adds tokens when there is nothing to extract or compute.